On a long train ride with no connection to speak of, a game developer wonders where a Claude Code usage report gets its data and whether it has to fetch history from a server. For the Receipts plugin, everything is read locally, using file I/O and read-only `git`, with no network calls. Its data source is his own session history, which is already on disk at:

```
~/.claude/projects/**/*.jsonl
```

Because the `git` commands are read-only, gathering the data does not change his repositories. The Receipts README notes that a small summary does reach the model: his name from `git config`, aggregate counts and project names.